**Does Claude Code 101 skip installation?**

*A colleague told me the Claude Code 101 course on Claude Academy assumes you already have Claude Code set up and jumps straight to prompting. I saw a heading called "Your first prompt", which seems to back that up. True?*

Your colleague is mistaken, because installation has a lesson of its own. The "Your first prompt" part of Claude Code 101 holds two lessons, and "Installing Claude Code" is the first of them. The second lesson is named "Your first prompt", the same as the part that contains it, so the heading alone doesn't reveal the installation lesson. This part comes second in the course, after "What is Claude Code?" and before "Daily workflows".